**commonroom_list_action_destinations**

commonroom_list_action_destinations is a Common Room tool that the contact-actions skill calls for a given action. With `kind: provider` it lists connected providers, and for a CRM export the provider ID is itself the destination. With `kind: destination` it lists that provider's sequences, campaigns or call lists. With `kind: sender` it lists who can send. For Gong, HubSpot, Outreach and Zoom Engage, the sender should be passed when listing destinations so that personal flows and sequences show up.